**`!` patterns in Claude Approvals `paths`**

A `!` at the start of a `paths` pattern, as in `"!docs/**"`, takes the matching files out of the rule. The exclusion is local to the rule that carries it, so another rule in `.claude/approvals.yml` can still match those files. Claude Approvals requires each rule to have at least one pattern with no `!`. The item needs its double quotes, because a file with an unquoted `!` item is refused.

```yaml
  - purpose: "Everything except docs takes two people."
    paths: ["**", "!docs/**"]
    verdict: { claude: comments, seats: 2 }
```